**Q: Which productivity partners were added to Claude Marketplace?**

Asana, Glean, monday, and Zoom were the productivity listings that Anthropic named in its Claude changelog entry of November 4, 2026. They joined Claude Marketplace, where teams find partner tools and services to get more from Claude, in an update that also added partners for security, for development infrastructure, and for marketing and creative work. The entry introduced these names with the words "New listings include," and it reported that the Marketplace had reached over 25 partner agents and products in total.